For a quick demo, a developer at a fitness app company wants only the 20 newest colleagues in its Claude Enterprise organization. His Python script prints the entire staff instead:

```python
client = anthropic.Anthropic()

users = client.organization.users.list(limit=20)

for user in users:
    print(f"{user.id}: {user.email} ({user.role})")
```

This is how the SDK handles Admin API lists. While the loop iterates, the SDK fetches further pages automatically, so `limit` controls the page size and not the total. To show just 20 people, he stops the loop after the twentieth.

The `ant` command-line tool treats its option differently, depending on the resource. For member and invite lists, `--limit` sets the total number of results, so a value of 20 caps the output there. For group and role lists, `--limit` sets the page size.